Self-hosted Claude Managed Agents is available by request: contact your Anthropic account team to ask for access. If you belong to a Claude Console organization that already has access, sign in to the Claude Console at https://platform.claude.com and switch to that organization.